**Writing the "requirements" paragraph for an internal Java library that wraps Claude Managed Agents streaming. Does anything in our event loop tie users to a particular SDK release?**

Yes, if the loop iterates the stream object directly. With the Anthropic Java SDK (`com.anthropic:anthropic-java`), a for-each over what `streamStreaming(session.id())` returns works only on version 3.3.0 and newer:

```java
try (var stream = client.beta().sessions().events().streamStreaming(session.id())) {
    for (var event : stream) {
        // handle each session event
    }
}
```

So list 3.3.0 as the floor for any project that uses this form, and ask people on older releases to raise their dependency first. A version such as 3.24.0 is past that floor. The call lives in the SDK's `client.beta()` namespace, which is also worth a line in your notes.